Before turning on a spending cap, the engineer behind a hiking-trail recommendation app wants to know whether production traffic lands in the account's built-in catch-all area or in one the team created. The ID in the logs looks like all the others.

That catch-all is the default workspace, and its ID has the same `wrkspc_` prefix as any workspace, so the string alone doesn't tell. Take the value of the `anthropic-workspace-id` header from a Claude API response and pass it to Get Workspace, an Admin API endpoint, using an Admin API key. The default workspace comes back with `"name": "Default"`.

Use separate credentials for the two calls, because a key scoped to a single workspace doesn't work on the Admin API, and Admin API responses don't carry the header. The answer matters here: a spend limit on the default workspace might not count or stop some usage.